**Our repo has a steward SKILL.md with lots of rules, and I set PR Steward to Off for myself. Which one decides if it starts on my pull request?**

Your settings decide that. Two things are checked before PR Steward, the agent that pushes fixes to GitHub pull requests, reads any instructions:

* The option that you select under **PR Steward** in **Settings > Code** on claude.ai: **Off**, **Only when tagged**, **Act on its own** or **Customize**
* The **Include your draft PRs** toggle

Instructions such as the repository's `.claude/skills/steward/SKILL.md` are read only after that check. With **Off** selected, PR Steward starts on your pull requests only when you add the `claude-pr-steward-watching` label or comment `@claude steward` yourself.